Priya runs developer tooling at a logistics company on Claude Enterprise. The mobile team asks which Claude Code configuration is assigned to their group, and her usual answer comes from a spreadsheet she last updated months ago. She wants the stored value instead.

The Claude API has an endpoint for this, Get RBAC Group Claude Code Managed Settings. It retrieves the Claude Code managed settings of one RBAC Group, one of the organization's groups identified by an ID starting with `rbac_group_`:

```
GET /v1/organizations/claude_code/managed_settings/rbac_groups/{rbac_group_id}
```

The endpoint belongs to the Claude Code Managed Settings API, which is in beta and available to Claude Enterprise organizations only. Priya sends the request with an organization-level Admin API key that has the `read:claude_code_managed_settings` scope, plus the header `anthropic-beta: ce-claude-code-managed-settings-2026-10-06`. The group's settings document comes back in the `settings` field.